`forceLoginMethod`, `forceLoginGatewayUrl`, and `parentSettingsBehavior: "merge"` are the managed settings that administrators push to each developer's machine once a Claude apps gateway is serving. Delivery happens through mobile device management (MDM) or by writing the per-OS `managed-settings.json` file directly. Deploying them changes how Claude Code signs in: a leftover API key or claude.ai login is no longer accepted as a sign-in. For that reason the push should be planned together with the sign-in instructions that developers receive.